A chip design group wants its Claude agent to run regression jobs on the lab's own compute cluster and to keep notes from one run to the next. Its Python developer planned to start the ready-made job runner from the SDK.

Claude Managed Agents self-hosted sandboxes (beta) are available on Claude Models on Google Cloud (Anthropic managed), with two gaps. First, the pre-built self-hosted workers in the `ant` CLI and in the Python, TypeScript, and Go SDKs don't support this offering. The developer implements a custom worker that calls the Environments Work endpoints directly, with the roles and IAM permissions for environments.

Second, memory stores (beta) aren't supported in self-hosted sandboxes on this offering. A session that relies on a memory store has to run in a cloud environment, so the group can't combine the cluster and a memory store in one session.